Suppose a deck shows `$485M` on slide 3, `485` on the chart axis of slide 8, and `$485.0 million` in a footnote on slide 15. That is one number appearing three times, and find-replace catches only one of them. This example comes from deck-refresh, a skill in the pitch-agent plugin of anthropics/financial-services, which tells Claude to look for differences in scale (`$0.485B`, `$485,000,000`), precision (`$485.0M`, `~$485M`) and unit style (`$485MM`, `$485 million`, `485M`), along with values embedded in sentences or axis labels.